**`inferenceProvider` set to `gateway` (Claude Desktop on 3P)**

`inferenceProvider` is the configuration key that selects where Claude Desktop on third-party (3P) sends model requests. The value `gateway` selects an LLM gateway that you host and that implements the Anthropic Messages API. An administrator writing the configuration by hand pairs it with two more pieces: the base URL in `inferenceGatewayBaseUrl`, and credentials in keys such as `inferenceGatewayApiKey`.

```
inferenceProvider: "gateway"
```